**Getting a bottom line on whether an AI policy needs updating**

A lawyer asking whether a planned AI practice calls for a policy change gets one of three answers at the top of the report: POLICY UPDATE REQUIRED, ADVISABLE or NO UPDATE NEEDED. Five sections follow, on what's covered, what's missing, what conflicts, the use case registry and timing. Gaps use the format shown below. The report is the "AI Policy Check", the direct query output of `policy-monitor` in the `ai-governance-legal` plugin from anthropics/claude-for-legal.

```markdown
**Current policy:** [quote or "Silent"]
**What's needed:** [why this gap matters — legal, reputational, or expectation reason]

**Suggested language:**
> *Add to [section]:*
> "[Drafted text]"
```